The per-task results in the report from `evaluation.py`, part of the mcp-builder skill in Anthropic's anthropics/skills repository, describe each evaluation task individually. An entry shows the prompt and expected response, the agent's actual response, and whether the answer was correct, marked ✅ or ❌. It also gives duration and tool call details, the agent's summary of its approach, and the agent's feedback on the tools. The agent here is the Claude model using the MCP server's tools to answer.